A developer building a legal-research dashboard notices that an agent's progress log sometimes has holes. A laptop's Wi-Fi flickers for ten seconds, the dashboard reconnects, and a few steps the agent took never show up on screen.

This is expected behavior for Claude Managed Agents. A session's live feed, `GET /v1/sessions/{id}/events/stream`, uses Server-Sent Events (SSE) and has no replay. When the connection drops, whether from an httpx read timeout or a network blip, the new connection carries only the events emitted after it opened. Whatever happened during the gap is lost from the stream.

Those events can still be read from the session's history at `GET /v1/sessions/{id}/events`, a paginated list. The dashboard should open the stream on each reconnect, fetch that history to fill the hole, and remove duplicates by event ID.